A game studio's build engineer, Tomasz, has written a Markdown file for a helper in his Claude Code plugin. Two doubts remain. Is the file put together correctly, and will the helper start when the right kind of request comes in?

His file defines an agent, an autonomous subprocess described in Markdown with YAML frontmatter. The agent-development skill in the plugin-dev toolkit (GitHub repository anthropics/claude-plugins-official) lists two utility scripts in its `scripts/` directory, one for each doubt. `validate-agent.sh` validates the agent file's structure. `test-agent-trigger.sh` tests whether the agent triggers correctly.

The checks cover different ground: structure concerns the file itself, while triggering comes from the agent's `description` field. Tomasz uses `scripts/validate-agent.sh` for the first question and `scripts/test-agent-trigger.sh` for the second.